One admin screen for a theatre company's four venues should list newly enrolled devices next to each venue's logins. Each venue is a linked organization under one parent organization. The developer tries a single credential and only ever fills half the screen.

In the Compliance API Activity Feed (`GET /v1/compliance/activities`), the key decides which records come back. Device enrollments such as `trusted_device_enrolled` are account-level activities: they belong to a member's account and have a `null` `organization_id`. Only a key for the parent organization returns them, and that key never returns per-organization copies, the duplicates that the feed records for linked organizations.

A key for one linked organization works the other way. It gets that organization's copies, including copies of sign-ins and sign-outs, in place of account-level activities. The screen needs the parent key for devices and each venue's key for that venue's copies.